**Five misconceptions about risk detection**

Each claim below concerns risk detection, which reviews and flags agent sessions in self-hosted Claude Managed Agents, and each is wrong.

**"Deleting a session deletes its review."** Reviews live in your own database and remain after the session is gone. They have no expiry until you set `risk_detection.retention_age`, whose default is none.

**"I can try a retention value and back out."** Deletion of reviews and past checks can't be undone. It starts roughly a minute after the change is applied, and turning risk detection off doesn't stop it.

**"A retention value that's too short is ignored."** The outcome depends on `risk_detection.serve`. If that setting is absent and the server offers the feature, a value below `672h` is treated as `672h` and deletion goes ahead. If you wrote `serve: true`, the same value stops the server from starting.

**"A check reviews everything."** It covers the selected agents' sessions from the last 28 days. Very large sessions are skipped, and a spend limit of $2,000 USD a day at list prices applies.

**"Developers can manage it themselves."** The `developer` and `user` roles can run a check, and so can `admin`. Turning the feature on or off, selecting agents, viewing a check's cost and dismissing a session are all restricted to `admin`, as is enabling automatic pause. Pausing and resuming an agent is open to anyone who can update that agent, with one exception: an agent paused by risk detection or by an administrator can be resumed only by an administrator.